**ap-processor: total first, question second**

The ap-processor skill in Anthropic's Small Business plugin sets an order for how Claude asks a business owner to approve bills. Its Payment Run reference puts the rule in bold: "State the total before the question, not after." The reason it gives is that the dollar amount is what the owner is actually deciding, so the sum has to be in front of the owner by the time the request for approval arrives.